**Q: With Ralph Loop, a strong model is all that counts and the prompt hardly matters, since the loop just retries. Correct?**

No, one of the four principles in the README of the Ralph Loop plugin for Claude Code says otherwise. "Operator Skill Matters" holds that success depends on writing good prompts, not just having a good model.

The other three principles concern the loop and its failures. "Iteration > Perfection" says not to aim for perfect on the first try and to let the loop refine the work. "Failures Are Data" explains that "deterministically bad" means failures are predictable and informative, so you can use them to tune prompts. "Persistence Wins" says to keep trying until success, with the loop handling retry logic automatically.